**First time using the Anthropic Python SDK. What do I pass so Claude Opus 5.6 reasons before replying, and is there a gotcha?**

Pass `thinking={"type": "adaptive"}` in the Messages API call. Adaptive thinking means Claude fits the amount of reasoning to the request.

```python
client = anthropic.Anthropic()

response = client.messages.create(
    model="claude-opus-5-6",
    max_tokens=16000,
    thinking={"type": "adaptive"},
    messages=[{"role": "user", "content": "Is a 25% discount or a $15 coupon better applied first on $120?"}],
)
```

The gotcha is `max_tokens`. Thinking counts toward that limit, so the number has to cover the reasoning and the answer together. A value sized only for the visible reply ignores the tokens spent thinking; leave room for both.